In a coding agent, the user flips a switch from planning to editing while tests are running. The developer wonders where the new permission goes without rewriting the system prompt.

On Claude API models with preserved thinking that accept system messages, append a `role: "system"` message, which Claude treats as coming from the operator. It follows the user message carrying the tool result, and the assistant turn stays intact with its thinking:

```json
[
  {
    "role": "assistant",
    "content": [
      { "type": "thinking", "thinking": "", "signature": "..." },
      { "type": "tool_use", "id": "toolu_01", "name": "run_tests", "input": { "path": "tests/" } }
    ]
  },
  {
    "role": "user",
    "content": [
      { "type": "tool_result", "tool_use_id": "toolu_01", "content": "2 failed, 48 passed" }
    ]
  },
  { "role": "system", "content": "Plan mode is off. You can edit files." }
]
```

Breaking the placement rules returns a 400 error. Leave the message in place afterward, since deleting or rewording it invalidates later thinking.